**Qualifying a resolve or ignore on a Sentry issue**

Ignoring a Sentry issue can be qualified by a number of minutes or by a count, in five forms:

```
{"ignoreDuration":<min>}
{"ignoreCount":N}
{"ignoreWindow":<min>}
{"ignoreUserCount":N}
{"ignoreUserWindow":<min>}
```

Resolving can be tied to a named release with `{"inRelease":"ver"}`, to the next release with `{"inNextRelease":true}`, or to a commit with `{"inCommit":{"repository":"o/r","commit":"sha"}}`. According to the `sentry-api` skill reference in Anthropic's claude-tag-plugins repository, these objects are the options for the `statusDetails` field of the issue update body.